An engineer generates a weekly changelog digest for a software product. The prompt is pasted into several scripts, a laptop timer triggers the run, and once the agent starts he cannot redirect it.

Claude Managed Agents (beta) has a feature for each problem. Agent configurations are reusable and versioned: an agent bundles the model, system prompt, tools, MCP servers, and skills. With the Python SDK he defines it once:

```python
from anthropic import Anthropic

client = Anthropic()

agent = client.beta.agents.create(
    name="Changelog Writer",
    model="claude-opus-5-6",
    system="You write clear changelog digests.",
    tools=[{"type": "agent_toolset_20260401"}],
)

print(f"Agent ID: {agent.id}, version: {agent.version}")
```

Sessions, the running instances of that agent, reference it by `agent.id`. The session event stream lets his application handle events and steer the agent while it runs. Scheduled deployments run an agent on a recurring cron schedule, which takes over from the laptop timer.